**Releasing Claude Desktop versions on IT's own schedule**

Some IT teams want each new build of Claude Desktop for Windows to arrive only when they push it. In that arrangement the MDM (device management tool) is the sole update owner and distributes each new MSIX package at a time the administrators pick. So that the in-app updater doesn't conflict with it, Team or Enterprise administrators set the `disableAutoUpdates` policy to `1`, choosing this approach before they deploy.